A request fails if it names a user profile ID that the API doesn't know, because the API verifies the ID it receives. In the Claude for Foundation Models Swift package (beta, targeting the OS 27 betas), setting `userProfileID:` attaches two things to each request: the ID itself and the `user-profiles-2026-08-18` beta. An app that routes traffic through its own relay with `.proxied` must make that relay pass on both headers, the beta one and the one holding the ID, which is named `anthropic-user-profile-id`. In this example, `profileID` comes from the app's backend:

```swift
ClaudeLanguageModel(
  name: .opus5_5,
  auth: .proxied(headers: ["X-App-Token": "..."]),
  userProfileID: profileID
)
```

A `.proxied` model also takes the relay's address in `baseURL`.